**Our Postgres had a blip and all Claude apps gateway traffic failed, yet `/healthz` stayed green on every replica. Why?**

The two endpoints answer different questions. `/healthz` is the liveness probe, and it keeps passing throughout a Postgres outage. `/readyz` is the readiness probe, and it verifies that the store is reachable. By default it reports not-ready as soon as Postgres is unreachable, so every replica fails its readiness check at the same moment. Where traffic is routed only to replicas that pass the check, everything fails until Postgres recovers, including inference the gateway could still have served to signed-in developers. To ride out short outages, set `store.readiness_grace_seconds`, which needs Claude Code v2.1.282 or later on the gateway server.